**Q: rfq-to-quote Path B: what makes it give up on the prior model?**

Path B, in the rfq-to-quote skill of Anthropic's Claude for Manufacturing plugin, adapts a different part's model to the customer's drawing. The line falls back to C2, meaning the model is built from the drawing instead, in any of these cases:

- The prior model is not on file.
- It is not found.
- The user cannot open it.
- It has unsaved changes.
- A difference from the drawing is not controlled by one of its driving parameters.
- The regeneration fails.
- The read-back does not match the drawing.